A statistical programmer is building table shells for a new trial and needs the ground rules: how to summarize each kind of variable, what significance level applies and which variables the models adjust for.

Section 9.4.1 (General Approach) of the protocol generated by Anthropic's clinical-trial-protocol skill, in anthropics/life-sciences, sets these rules. Categorical data are summarized as n (%). Continuous data are summarized as mean ± SD, median, range/IQR, min and max. Inferential tests use alpha 0.05, two-sided unless specified, with 95% confidence intervals for treatment effects. Covariates are pre-specified: age, sex, baseline primary endpoint value, stratification factors and other relevant ones.

The programmer can also expect the rest of the analysis plan to be written out, because the skill tells Claude, in an instruction marked critical, to generate all subsections 9.4.1–9.4.9 with detailed methods.